**What problems does the Zoom plugin's iOS troubleshooting guide for the Video SDK actually cover?**

It covers four areas. The guide is the iOS common-issues page in the Video SDK skill of the Zoom plugin, which lives at `partner-built/zoom-plugin` in Anthropic's knowledge-work-plugins GitHub repository. The Zoom plugin is a Claude plugin for planning, building and debugging Zoom integrations. The page's four headings deal with a join that fails with a token or auth error, media controls that appear stuck, a participant list or video tiles that fall out of sync, and binary issues at build time or at runtime. Each area comes with two short checks for an iOS developer to work through.